**A colleague told me Anthropic's safeguards mean prompt injection isn't a concern in Claude Cowork anymore. True?**

No, the risk is still above zero. Anthropic has put safety measures in place for Claude Cowork, among them model training and content classifiers, but those measures don't eliminate prompt injection attacks. Cowork carries risks of its own because it is agentic and has internet access. That is why users are still expected to watch for suspicious actions by Claude, keep browser and web access to trusted sources, and stay away from granting access to files that hold sensitive information.